**Q: Before I adapt the Cookbook's Claude RAG agent, what does one row of its ArXiv data look like? Whole papers?**

Rows are pieces of papers, not whole ones. The Claude Cookbook tutorial "Claude RAG agents with LangChain v1" (March 14, 2024, Python) uses the prechunked dataset `jamescalam/ai-arxiv2-chunks`, and each record stores its passage of text in the `chunk` field.

Alongside it are fields such as `doi`, `chunk-id`, `id`, `title`, `summary`, `source`, `authors`, `categories`, `published` and `updated`. For example, `dataset[1]` has `doi` `'2401.09350'`, `chunk-id` `1` and `id` `'2401.09350#1'`. Its title is "Foundations of Vector Retrieval", its author is Sebastian Bruch, and `published` reads `'20240117'`. Some fields can be empty: `comment` and `journal_ref` are `None` in that record.